A cardiologist is planning a Phase 3 drug trial with no federal grant behind it. He wonders whether a protocol outline written for government-funded research is any use to him.

The file FDA-Clinical-Protocol-Template.md, part of the clinical-trial-protocol skill in Anthropic's anthropics/healthcare repository, answers this in its preface. It is a suggested format for Phase 2 and 3 clinical trials funded by the National Institutes of Health (NIH) and conducted under a Food and Drug Administration (FDA) Investigational New Drug (IND) or Investigational Device Exemption (IDE) application. Investigators on those NIH-funded trials are encouraged to use it.

The preface adds that the template may also be useful to others developing phase 2 and 3 IND/IDE clinical trials. If the cardiologist's trial runs under an IND, he falls in that second group and can use it as a suggested format.